**In the Google Admin console I picked "Specific Google data" for the Claude Console app (we use Claude Models on Google Cloud (Anthropic managed)). Is the Claude API scope the only one I need to list?**

You need three. Under **Specific Google data**, the app is able to request only the scopes that you name, so specify the full set:

```text
openid
email
https://www.googleapis.com/auth/claude.api
```

The `email` scope is also written as `https://www.googleapis.com/auth/userinfo.email`; both spellings refer to the same scope. These three are the only scopes the Claude Console requests. After entering them, click **Continue**, review the settings and click **Finish**. The change can take up to 24 hours to apply.